# Worked Example: One Request Through the Research Desk

The Research Desk workshop app (anthropics/cwc-workshops, built on Claude Managed Agents) suggests this request to its head of research, the agent the user chats with:

> Sweep NVDA, AMD and MU and rank them by margin durability. Where is inventory piling up?

**The head checks what the desk already knows.** It reads the desk's memory store, which holds per-company notes under `/companies/<TICKER>/…` and memos under `/memos/…`. Every session shares this store, and it persists across runs. The head dispatches analysts where it needs fresh work.

**The head calls its custom tool.** That tool is `dispatch_analysts`, and the app's own server fulfils it. The orchestrator in `src/lib/orchestrator.ts` watches the head session server-side and answers the call using the Managed Agents `requires_action` mechanism.

**The server fans out.** Code in `src/lib/analysis.ts` runs one filing analyst session per ticker, with bounded concurrency. If the head dispatches all three tickers, that makes three analyst sessions. Progress appears inline, and every session links to the Console.

**Each analyst delegates and is graded.** Through the multiagent feature, an analyst coordinates two sub-agent specialists: a financials extractor and a risk analyst. The analysis runs as a `user.define_outcome` against the rubric in `prompts/analyze_rubric.md`.

**Results fan back in.** Each analyst writes what it learned into the shared memory store. The ranked report comes back in the same conversation, which persists across visits. Separately from chat, a scheduled deployment produces a standing weekly memo.